**Cleaning up after a failed tunnel install: what has to stay?**

*My habit with a broken Helm install is to clear out leftover Secrets before trying again. Any reason not to do that for a Claude Enterprise MCP tunnel?*

There is a specific reason. Leave the `mcp-tunnel` Secret in place, and leave its namespace in place as well. Even though the install failed, that Secret can hold a certificate authority (CA) that is already on the tunnel.

The recovery path for a hook error is to read the setup Job's log, correct the error, and run setup again. The procedure for running setup again tells you when `helm uninstall` is appropriate. If you installed under another name, that name replaces `mcp-tunnel`, and the same caution covers your Secret and namespace.